When the agent writes a file and no download chip ever turns up in the assistant-ui × Claude Managed Agents quickstart, the first suspect is a call the organization may not have enabled yet. The app degrades without breaking: `lib/managed-agents/session-files.ts` handles the error, mounted uploads are still listed, and a file not in that session's set still cannot be downloaded. The call in question, a newer part of the API that lists a session's produced files, is `files.list({ scope_id })`.